**Briefing: the MYOB plugin for Claude**

MYOB is a listing in the Claude plugin marketplace for understanding MYOB business finances with Claude. Its stated purpose is to let users see how their business is performing directly from a Claude conversation. The listing carries a note that the feature is currently in beta.

**What it provides.** The listing refers to the integration as MYOB MCP and describes it as giving "a fast, read-only view of your MYOB Business numbers, from profit and loss to sales, receivables and payables, with plain-language summaries and clear tables." Receivables are amounts that customers owe a business, and payables are amounts that the business owes to others. Read-only means that the plugin is for viewing these figures and does not change them.

**What it contains.** Tools are the named operations that a plugin makes available to Claude. The MYOB listing names seven:

- `myob_get_business_info`
- `myob_get_financial_year_dates`
- `myob_get_outstanding_customer_balances`
- `myob_get_outstanding_payables`
- `myob_get_profit_loss`
- `myob_get_sales_invoice_totals`
- `myob_get_standard_payment_terms`

Every one of the seven names begins with `myob_get_`, a pattern consistent with the listing's description of read-only access.

**Points to keep together.** The claims about speed and presentation come from the marketplace listing itself. The numbers in view are the user's MYOB Business numbers, the results come with summaries in plain language and with tables, and both the description and the tool list belong to a feature that is currently in beta.